Token counts that leave out the work of subagents come from reading the narrower of two dicts on a Python Agent SDK `ResultMessage`. The one recommended for token and cost accounting is `model_usage`. The narrower one counts just the top-level agent loop, skips nested and auxiliary model calls, and reports each turn separately in streaming input mode. That dict is `usage`, and its keys appear below.

```python
def main_loop_tokens(message):  # message is a ResultMessage
    usage = message.usage or {}
    return (
        usage.get("input_tokens"),
        usage.get("output_tokens"),
        usage.get("cache_creation_input_tokens"),
        usage.get("cache_read_input_tokens"),
    )
```